Server-side fallback, set through the `fallbacks` parameter of the Claude API's beta Messages API, retries a request on substitute models after the requested model declines for policy reasons. Some models don't support it. On those models, a `/v1/messages` request that passes a list of fallback models returns a 400 error. The list form looks like this, with a placeholder for the model:

```json
{
  "fallbacks": [{"model": "<substitute model>"}]
}
```